`credential_host_restricted` is what the Claude Tag API returns when a credential is added for a host that any of the organization's Bundles blocks on port 443. The block comes from a block entry, a domain rule that refuses Claude's requests to a host. Existing credentials are handled differently: they follow the order of precedence, which ranks a channel's Bundles ahead of its workspace's and lets a block entry win at the same level. The API is in beta, for Claude Enterprise organizations only.